**I'm new to hooks. Is there a way to know whether a person started a skill or Claude picked it up by itself?**

For the shell commands that run while a skill loads (injected commands), yes. Claude Code's `PreSkillShellCommand` hook, available in v2.1.332 or later, receives an `invoked_by` field with one of three values:

* `"user"`: you typed the skill's name, or an Agent SDK app sent it
* `"claude"`: Claude invoked the skill, or a session-scoped scheduled task did
* `"other"`: anything else, such as a subagent that preloads the skill

Note that `"user"` doesn't always mean a person at a keyboard, since Agent SDK apps report it too, and a session-scoped scheduled task counts as `"claude"`.